A sales operations manager is writing a one-page overview of the Claude plugins her team might adopt. One of them, meant for product tours and live sales demos, shows a long column of tool names, and she wants a simple way to group them.

The tools listed for the Reprise plugin on the Claude marketplace sort into two families by prefix, the first word of each name. One family begins with `clone_` and includes `clone_get`, `clone_list`, `clone_path_get` and `clone_session_end`. The other begins with `injection_`, as in `injection_dataset_create`. Every tool name shown on the Reprise listing starts with one of those two prefixes, so two headings cover the list. Her overview can therefore read: Reprise, clone tools and injection tools.